**Q: I'm wrapping the Claude API's user profile delete call in our internal client. Which Anthropic-specific headers should my wrapper let callers set, and are any of them mandatory?**

The Delete User Profile endpoint (`DELETE /v1/user_profiles/{user_profile_id}`, in the beta section of the Claude API reference) lists three headers, and each one is marked optional:

- `anthropic-version`, a string. Anthropic's curl examples set it to `2026-10-21`.
- `anthropic-beta`, an array of `AnthropicBeta` values.
- `anthropic-workspace-id`, a string. The example for Claude Platform on AWS includes it.

Your wrapper should treat `anthropic-beta` as a list and the other two as single strings. Authentication is separate from these three: the api.anthropic.com example also sends `Authorization: Bearer $ANTHROPIC_API_KEY`.